**Which Claude Code sessions cap background commands**

In a terminal, desktop app or VS Code session, a command running in the background had no time cap as of Claude Code 2.1.288 (October 2, 2026). The same command remained subject to one under `-p`, the Agent SDK, CI or a cloud session. These four are the unattended sessions, the only places where that release kept the background command time limit.